**What counts as "submitted" in the k12-teacher-skills CLA? Only code commits, or issue comments too?**

The term reaches well past commits. In the Individual Contributor License Agreement (CLA) v2.2 for Anthropic's k12-teacher-skills project, "submitted" means any form of electronic, verbal or written communication sent to Anthropic, PBC or its representatives. The examples, which are not exhaustive, are electronic mailing lists, source code control systems and issue tracking systems that are managed by or on behalf of Anthropic for the purpose of discussing and improving the Work, meaning the products Anthropic owns or manages. One exclusion applies: communication that you conspicuously mark, or otherwise designate in writing, as "Not a Contribution" is left out of the definition.